One million input tokens plus one million output tokens comes to $30 at the base rates of Claude Opus 4.6: $5 for the input and $25 for the output. A developer who wants to halve that amount can send the work in batches, where input and output are each 50% off. The Claude Platform feature that carries this discount is the Batch API.